**`/api/auth/status` in the Zoom plugin's In-Client OAuth example**

`/api/auth/status` is a backend route in the In-Client OAuth example of the partner-built Zoom plugin in Anthropic's `knowledge-work-plugins` repository. It reports a user as authorized only when tokens exist in the session and their `expires_at` value is later than `Date.now()`. The frontend calls it before starting authorization and, if the answer is authorized, shows the app without authorizing again.

```javascript
router.get('/api/auth/status', (req, res) => {
  const tokens = req.session.tokens;
  const authorized = tokens && tokens.expires_at > Date.now();
  res.json({ authorized });
});
```